The ✅ "confidently privileged, no flag" tier in Anthropic's privilege-log-review skill (litigation-legal plugin, claude-for-legal repository) is designed to bypass attorney review, so the skill restricts it for in-house counsel. Claude is told never to place an in-house communication there without stating which privilege regime applies. When the jurisdiction is non-US or the matter touches EU regulators, the ✅ tier does not exist for in-house communications. All of them go to 🟡 "flag for attorney review with jurisdiction note", with review by a litigation specialist in that jurisdiction before privilege is asserted.